# Compatibility reference: prerequisites for `speed` and `inference_geo` on an agent

Two settings in the `model` object of a Claude Managed Agents agent (beta, header `managed-agents-2026-04-01`) work only when conditions outside the setting itself are met. Review them before creating the agent.

## Fast mode

- **Written as:** `{"id": "claude-opus-5-5", "speed": "fast"}`
- **Depends on the model:** it must support fast mode on Claude Managed Agents.
- **Cost:** premium pricing applies.

## Inference geo pin

A pin fixes the geo in which the agent's inference runs.

- **Written as:** `inference_geo` beside `id`, with the value `"us"` or `"global"`.
- **Depends on the model:** setting the field on a model without support for it returns a 400 error.
- **Depends on the workspace:** the value is checked against the `allowed_inference_geos` list.
- **Depends on related agents:** a `multiagent` configuration, which lets an agent hand work to other agents, has a `predefined_agents` list under `subagents` and another under `workflows`. The agent and all listed agents either share one pin or have none. An agent pinned to `"us"` therefore can't list one pinned to `"global"`, and it can't list an unpinned one either.

This Python SDK example, with `client` already configured, creates an agent on Claude Opus 5.6 whose inference stays in the US and prints the stored pin:

```python
agent = client.beta.agents.create(
    name="Geo-pinned assistant",
    model={
        "id": "claude-opus-5-6",
        "inference_geo": "us",
    },
    system="You are a helpful assistant.",
)

print(f"Inference geo: {agent.model.inference_geo}")
```

Java and PHP spell the field `inferenceGeo`, while C# and Go use `InferenceGeo`. On Amazon Bedrock, parts of agent configuration work differently.